**Q: We resend the same reference text to Claude maybe twice a day. Is prompt caching worth setting up for that?**

That pattern is a poor fit. Prompt caching in the Claude API is most effective when the same content appears extremely frequently in your requests. The cache lifetime shows why: cached content lives for 5 minutes by default, or 1 hour if you choose the extended option with its higher cache-write price. Two requests many hours apart fall outside both windows, so the second has no saved preprocessing work to reuse. The feature pays off when identical content recurs in rapid succession, because each reuse is faster, costs less for the cached portion, and refreshes the default 5-minute timer for free.